**Q: My MCP server in Claude Code says `Failed to connect` one day, and a teammate's says `Connection error`. Do those always mean the server is down?**

Not always. In Claude Code, both statuses mean that the MCP (Model Context Protocol) server didn't start or that its URL didn't respond. Either one can also show up for an HTTP server that rejects the token you configured in `headers.Authorization`, so a bad token can look like an outage.

A missing token looks different. When a server wants a token that you haven't configured at all, Claude Code shows `! Needs authentication` instead of either failure status. You can see which of the three you have with `/mcp` inside a session or `claude mcp list` in your shell.